Leila's retro documents are scattered. The template sits in one place, the open action items in another, and last sprint's notes take a search to find. Each new draft ends up in a slightly different format.

A working folder in Claude Cowork fixes this for retro prep. Leila keeps three things together: the retro template, the running action-items list and last sprint's retro. Her folder might look like this:

```
Platform / retros / 2026-sprint-08
  retro-template.md
  sprint-07-retro.md
  retro-action-items.md
```

She sets that folder in Cowork's chat bar. Claude reads the format from the files there, and it writes both the sprint retro and the on-call handoff back to the folder, so the two new documents live next to their predecessors.